**`incomplete_content` in Resumable Messages**

`incomplete_content` is a list in a Claude API response under the Resumable Messages beta. When the response stops at `max_tokens` or the server timeout, the list shows the incomplete block from its start. The item's type is `incomplete_` followed by the block's type, so an unfinished `text` block appears as `incomplete_text`. A response that stops between blocks has an empty `incomplete_content`.